**Anthropic managed or Google managed: cited responses in either**

Who manages the Claude offering on Google Cloud makes no difference to whether an answer can be traced to its supporting text. A research assistant app that shows readers the passage behind each statement can run on Claude Models on Google Cloud (Google managed) or on Claude Models on Google Cloud (Anthropic managed). Both provide Messages API support, across all models, for the feature that supplies those passages: citations.